A working pocket computer that pairs with Claude Desktop over BLE, short for Bluetooth Low Energy, is what the user has once setup of the M5Stack Cardputer-Adv is complete. The setup itself is done with the device plugged in over USB-C, while the pairing with Claude Desktop uses BLE. The Claude Code plugin whose onboarding produces this result is Anthropic's cwc-makers.